**Code review: a metric for dropped thinking blocks**

*Context.* A team using Claude Fable 5.2 through the Claude API added telemetry for preserved thinking, the check that drops a replayed `thinking` block in `drop_block` mode when the conversation before it was edited. The first draft, in pseudocode:

```text
for each response:
    breaks += number of input_transformations entries
```

**Comment 1: wrong unit.** This sums entries across requests. One stale block is reported again on every subsequent request that includes it, so a single edit at turn 3 of a ten-turn conversation produces entries on eight responses while amounting to one break. Count newly dropped blocks per conversation.

The author revised it:

```text
for each entry in input_transformations:
    seen[conversation].add(entry path)
```

**Comment 2: unstable key.** Paths are positions. If the harness truncates or compacts history, a block lands at another index and enters the set twice. Look the `path` up in the body you sent and key on the block's content:

```text
for each entry in input_transformations:
    block = resolve entry path in the request body sent
    key = data if block is redacted_thinking, else signature
    seen[conversation].add(key)
```

**Comment 3: match the probe.** The replay script `drop_block_probe.py` already deduplicates by the block itself and still stores the path in its record. For each conversation it summarizes `first_break_turn`, `distinct_dropped_blocks` (how many turns of reasoning were lost) and the patterns it saw. Reporting the same fields from telemetry makes the two sets of numbers comparable.